A signal crossing its threshold does not always warrant a page, so each row in the fictional web shop's policy also states how long the condition must be sustained and when it is exempt. The illustrative exemptions show three patterns: log and watch during a posted deploy window, with a higher limit that still pages; post to the existing thread when the payment processor's status feed has already declared an incident; and ignore a known nightly import window. Together the rows form the paging policy table in ONCALL.md, the example in Anthropic's oncall-kit.